**Questions and answers: JSON Schema for Claude tools on Amazon Bedrock**

*What is the schema for?*
A tool function is code, such as a plain Python function, that runs when Claude requests it. Each one needs a JSON Schema describing it to Claude. From the schema, Claude learns what arguments the function requires and gains an understanding of when and how to use the tool.

*Was JSON Schema designed just for LLMs?*
It isn't just an LLM concept. JSON Schema is in common use for data validation across many programming contexts, and there are plenty of online tools that help with generating schemas.

*What belongs in a tool's description?*
Three things belong there: what the tool does, when to use it, and what it returns. Aim for 3 to 4 sentences, and give each parameter a detailed description as well. For a weather tool, the description could read: "Gets the weather for a location. Use it when the user asks about the weather in a particular place. It returns the weather API response as JSON."

*Do good descriptions replace good function design?*
The function has best practices of its own. Its arguments should have well-chosen, descriptive names, and it should validate inputs and raise an error when they fail. A `get_weather` tool function, for instance, raises a `ValueError` for an empty `location` and otherwise returns the weather API's response as JSON:

```python
def get_weather(location):
    if not location:
        raise ValueError("location cannot be empty")
    # otherwise call the weather API and return its response as JSON
```